`BetaAsyncAbstractComputerToolset20260801` is the base class to subclass when a computer toolset driver, the code that carries out desktop tools such as `screenshot` and `type`, is used with the `AsyncAnthropic` client of the Anthropic Python SDK. On this beta class the tools and `close` are all declared with `async def`. The methods below would sit in such a subclass, where `self.backend` is your own object that reaches the desktop.

```py
async def type(self, context: BetaToolsetCallContext, input: BetaComputerTypeInput) -> None:
    self.backend.type(input.text)

async def close(self) -> None:
    await super().close()
    self.backend.close()
```